The engineer behind a recipe-planning app blocked out an afternoon to reconfigure her agent server. She wants to try a Claude model released after the server version she installed, and she assumes it must be registered by hand somewhere.

Her self-hosted Claude Managed Agents server uses the default `inference.provider` value, `anthropic`, which sends model calls to the Claude API. With `anthropic`, and equally with `bedrock` (Amazon Bedrock), a model newer than the server's release usually needs no configuration. The server finds it in the provider's model list.

She can name the newer model in the agent by its Claude API ID and save the agent. If the server hasn't found the model, the save fails with `model is not supported`. On `anthropic`, the cause to check is whether the server can read the model list.